Suppose your only access to Claude is through Amazon Bedrock, Microsoft Foundry, or Google Cloud's Agent Platform, and you want Claude Code to test a web app in your browser. That access alone isn't enough, and you'll need a separate claude.ai account. Third-party providers like these are among the unsupported setups for connecting Claude Code to the Claude in Chrome browser extension.